How does Claude find out that its request to send an email was refused? It receives a normal failed tool result. When a Go handler checks approval first and returns an error on refusal, execution leaves the function before the email code is reached, so nothing is sent. The beta tool runner in the Claude API's Go SDK (`BetaToolRunner`, from the `toolrunner` package) passes that error to Claude as a `tool_result` with `is_error: true`.